A serious adverse event can also be a study endpoint, as all-cause mortality can be, and then its reporting follows the protocol. One condition changes that: evidence suggesting the drug and the event are causally related, as in death from anaphylaxis. The investigator then has to report to the sponsor immediately. This rule and its exception are part of 21 CFR 312.64(b), quoted in Section 8.3.6 of the FDA clinical protocol template in Anthropic's clinical-trial-protocol skill.